**Q: What do I have to pass in when my Android app joins a Zoom Video SDK session?**

Three inputs, according to the Android Lifecycle Workflow page of the Zoom plugin for Claude, a partner-built plugin in Anthropic's `knowledge-work-plugins` repository:

- the session name/topic
- a display name
- the token

The wording of step 3 is "Join session with session name/topic, display name, and token." The token is the one that the app requested from its backend in step 1, using the app's auth context. By the time of the join, the app has also finished step 2, in which it initializes the SDK and registers core listeners.